Before shipping a bike-share maintenance planner, a developer audits the code and finds the same preview flag typed into dozens of Anthropic SDK calls. She wants to know which copies can be deleted.

Her planner is built on Claude Managed Agents, which is still in beta and is enabled by the header `managed-agents-2026-04-01`. The SDK adds that header with no developer action on six namespaces under `client.beta`:

- `agents`
- `environments`
- `sessions`
- `vaults`
- `deployments`
- `deployment_runs`

Hand-typed copies on those calls are unnecessary. One copy must stay, however. `client.beta.files` is not among the six, and filtering `files.list` by `scope_id` to see a session's files requires the header, so that call keeps `betas: ["managed-agents-2026-04-01"]`. Any copy on `client.beta.memory_stores.*` must go: the SDK sets `agent-memory-2026-07-22` there, and both headers together return a 400.